A move between cloud platforms or accounts counts, under Claude's preserved thinking feature, as the same kind of event as a model switch. Preserved thinking determines which thinking blocks from earlier turns a supported model such as Claude Opus 5.5 can use, and the guidance for a move is to keep sending the full history. One warning is specific to Claude Code and the Claude Agent SDK: there, a conversation that comes from another organization can get a 403 error.